Retiring a self-managed seat tier in Claude for government (a tier under the organization's own control) begins with clearing everything that refers to it. Users on the tier and mappings on the **Group mappings** page that target it have to be reassigned or removed, since a single remaining reference causes the removal to be refused. After that, the owner opens the tier under **People > Tiers** and clicks **Delete**, a step that cannot be undone.